**Q: When a Claude Code session POSTs to some service through the self-hosted Agent Proxy, who sees the body?**

For an allowed request, the proxy forwards it from your network to the service or host, which can be inside your network or outside it. Today, bodies pass directly between the proxy and the host. Two cases differ:

- GitHub traffic that the proxy relays, in sessions that use Anthropic-managed git, goes through Anthropic with its body.
- When the host is Anthropic's, the request reaches Anthropic or the provider that serves the site, body included. A third-party provider serves `code.claude.com/docs`, for example.

What the session reads, such as a response, can still reach Anthropic in the session's transcript.